**What decides how Claude Code data is handled**

Data retention and compliance posture in a Claude Code deployment follow from one decision: the API provider, which is the service through which Claude Code connects to Claude. The question of model training has the same answer across four kinds of plans. Whether an organization is on a Team plan, an Enterprise plan, the Claude API, or a cloud provider plan, Anthropic doesn't train models on its code or prompts.